The benchmark figures in Anthropic's guide "Optimizing for cost and intelligence" for Claude Platform come from Anthropic-internal runs of each benchmark, except where an individual benchmark reference says otherwise. Costs in the guide are given in US dollars, and unless a note states a different basis, they reflect the list prices that were in effect when the benchmark ran. A cost figure is therefore tied to the date of its run, and a later price change is not reflected unless a note says so.